When should a missing sessions token go to support? In a Claude Managed Agents (beta) self-hosted environment, that step applies if a worker that both polls and runs work in a single process still logs `the work item carried no sessions token`. Where a spawn script starts a separate sandbox for the work, there is a fix on your side. The per-session `secret` has to reach the worker inside the sandbox, so have the script forward the `ANTHROPIC_WORK_SECRET` environment variable into it.